**Q: My app uses the Claude Agent SDK. Claude asks permission to run some tool, and the user realizes they want a totally different task done. Do I cram that into the deny message?**

A deny message suits a nudge: you block the tool in your `canUseTool` callback (the function that receives Claude's approval requests), add guidance, and Claude reads it and decides how to proceed. For a complete change of direction, use streaming input instead and send Claude the new instruction directly. Doing so bypasses the tool request that is pending and hands Claude entirely new instructions to follow. So "archive these files instead of deleting them" belongs in a deny message, while "drop this and work on something else" belongs in streaming input.